**Can Terraform handle Claude Developer API keys or invites?**

Managing Developer API keys, sending invites, and pulling usage reports are all jobs for direct Admin API calls, because the Anthropic Terraform provider's coverage of that API doesn't extend to them. What Terraform does manage at the organization level is workspaces with their members, service accounts, federation rules, encryption keys, and OpenTelemetry destinations. The provider's name for that group is organization resources, and they call the Admin API on your behalf.